**Why a Claude Code plugin's language server config fails validation**

Several rules govern a language server config in a Claude Code plugin. A misspelled or extra key fails validation, as the config is a strict object. A value like `"gopls serve"` isn't allowed for the binary, where spaces are permitted only if the value begins with `/`; `serve` goes in `args`. The extension map can't be empty, and its keys take a leading dot, as in `".go"`. The binary and the map must always be present under each `lspServers` entry, in the fields `command` and `extensionToLanguage`:

```json
{ "command": "gopls", "extensionToLanguage": { ".go": "go" } }
```